**Q: New here. What does the analyzer subagent actually hand back in a Claude hill-climb round, and does it read every transcript first?**

It chooses what to read. In eval hill-climbing (improving a Claude-powered app in rounds against a fixed eval), the analyzer scans the train split's scores to pick transcripts, using whatever method suits: sorting by the target metric, diffing low scorers against high scorers, correlating across metrics, or spotting cases stuck flat across rounds.

What comes back is a proposed change with a short rationale, and that rationale cites the specific traces motivating it. Save the rationale to `vN/change.md` for that round, so there is a clean record of what was tried and why.